**`request_id` and `error.details` in Plugins API errors**

`request_id` sits in the body of a Claude Enterprise Plugins API error, which follows the standard Claude API error shape; quote it when contacting support. `error.details.error_code` is added when a status has several causes needing different handling, with `plugin_id` or `plugin_version_id` under `error.details` when the cause involves one.

```json
{
  "type": "error",
  "error": {
    "type": "invalid_request_error",
    "message": "...",
    "details": {
      "error_code": "plugin_name_taken",
      "plugin_id": "plugin_01Hq3vX8kZcN2mB7pR4tY9wL"
    }
  },
  "request_id": "req_018EeWyXxfu5pfWkrYcMdjWG"
}
```